**`tool_result` blocks belong to the Messages API flow**

`tool_result` blocks are how a Messages API integration on Claude Platform sends the outcome of a tool call back to Claude. The tool itself is defined in the `tools` parameter of the request. Managed Agents uses different mechanics for the same job: the developer declares the tool on the agent with `type` set to `"custom"`, and each call that Claude makes arrives as an `agent.custom_tool_use` event. The product in use therefore decides both where the tool is declared and how its calls are handled.